**`Error: Workspace not trusted. This terminal ...` from `claude ultrareview`**

`Error: Workspace not trusted. This terminal ...` is a Claude Code message from `claude ultrareview`. It means the terminal reported no row and column count, or can't fit the trust question and its warnings. No review started, and the exit code is 1. Enlarge the terminal or use one that reports its size, then run `claude ultrareview` again. Outside your home directory, you can also run `claude` in the folder once and accept the trust dialog, so later runs there don't ask.